Seeing `o-xxxxxxxxxx` in an Enterprise Frontier Safeguards (EFS) CloudFormation template or Terraform file means it is a review copy from Anthropic's documentation. The string stands where Anthropic's AWS organization ID belongs, so an Amazon S3 setup built from such a copy fails **Test setup**. Don't deploy it, and don't copy a trust policy out of it. Both files have headers that explain how to deploy, and those headers don't make the copies deployable.